**What `error.type` do I match for conflicts in the Compliance API? I assumed there'd be a dedicated conflict type.**

A Compliance API 409 Conflict has no type of its own. Its body carries `invalid_request_error`, which 400 responses also use, so the HTTP status code is what identifies it. A 409 means the request was well-formed and authorized but conflicts with the resource's current state, such as deleting a classic project that still has chats attached.

```python
def classify(status, body):
    if status == 409:
        return "conflict"
    if status == 400 and body["error"]["type"] == "invalid_request_error":
        return "bad request"
    return "other"
```

This Python function checks the status first. For a conflict, resolve the state, for example by detaching child resources, and only then retry.